A researcher may want Claude to list lung cancer studies in a given city that have the status RECRUITING and sit in a particular development phase between PHASE1 and PHASE4. Another may look for COMPLETED trials of a named drug, or for studies tied to a sponsor, state or country. Searches like these, which can use Boolean operators and benefit from medical synonym expansion, run through `search_trials`, the main discovery tool in Claude's ClinicalTrials.gov connector.